Two kinds of Claude traffic fall outside zero data retention (ZDR) when you offer it to your customers. One comes from customers who aren't eligible. On models covered by your terms, it stays on standard data retention and is separated from eligible requests, for instance in its own workspace. The other arises when a customer serves Claude onward to its own customers. That onward traffic can't get ZDR, because for such a customer ZDR is limited to internal use.